Someone reports an odd answer from an insurance company's claims-drafting agent, three weeks after the conversation was deleted. The developer assumes the trail is gone and considers building a side table that links replies to users.

Self-hosted Claude Managed Agents, the setup where you run the server and database, already keeps such a link. The server stores a record of each model reply, by default for 45 days, even after you delete the session. An administrator can use that record to find the session and the people behind a reply, and three weeks falls inside the default period.

The record won't bring the text back, because it holds no conversation content. It holds IDs and, with single sign-on, people's identifiers, which can be email addresses. Setting `store.model_request_retention_days` to `0` stops these records.